**Q: We haven't configured anything about context length. Will self-hosted Claude Managed Agents let a long conversation fill the model's whole window?**

With default settings, a turn compacts its history before that point, once the context reaches about 90% of the model's context window. If you want a different threshold, set `compaction.triggers` in the server's YAML settings file. It's keyed by model ID, and each value is a context size in tokens, so different models can compact at different points. Two restrictions apply: a value can't be lower than `50000`, and every model that you list must support compaction. The setting has no environment variable, so the file is the only place for it.